**Why a plugin recommendation line never reaches the model in Claude Code**

When Claude runs a command through the Bash or PowerShell tool, one kind of line is taken out of the output before the model reads it, and the user receives a one-time plugin install prompt in its place. An unrecognized protocol version in `v` or an unrecognized hint kind in `type` does not leave the line behind; Claude Code still strips it. The line treated this way is the `<claude-code-hint />` tag, emitted by CLIs whose plugin is in an official Anthropic marketplace.